Five categories of work gain from being handed to a separate Claude instance in Claude Code: tasks heavy on research, sets of tasks that are independent of one another, reviews needing a fresh perspective, verification ahead of a commit, and pipeline workflows with distinct phases. Learning to recognize these makes the feature far more effective, according to Anthropic, which lists them in its guide to Claude Code subagents.